**We set `requiredMinimumVersion` in Claude Code's managed settings a while back. That pins everyone to the version we reviewed, so we can leave it alone?**

It doesn't pin anyone, and it shouldn't stay fixed. `requiredMinimumVersion` is only a floor: Claude Code refuses to start on a version below it, while newer versions still start. To keep engineers on versions your organization has assessed, also set `requiredMaximumVersion`.

The floor needs upkeep too. Later Claude Code releases have fixed further gaps in how managed settings are enforced, so raise `requiredMinimumVersion` as your organization approves newer builds. Keep in mind that the key arrived in a build from early June 2026 and works only on that build and later ones.